Python and Go, two of the SDKs for writing self-hosted workers in Claude Managed Agents (beta), handle a hung call to a wrapped MCP server identically when the MCP client lacks a timeout. In both, the backstop, meaning the fallback limit that finally produces an error tool result, is the worker's tool call limit. It fires after 325 seconds in either language. TypeScript is different: its backstop is the MCP SDK's default request timeout, at about a minute.